**Six repositories, one set of standards**

A team lead called Rosa copies the same security checklist into six projects and regularly forgets to update one. She wants a single copy that each project points to.

Claude Code's `.claude/rules/` directory, which holds markdown instruction files, supports symlinks. Rosa can link a whole directory or one file:

```bash
ln -s ~/shared-claude-rules .claude/rules/shared
ln -s ~/company-standards/security.md .claude/rules/security.md
```

Two conditions apply because these targets are outside the working directory, which makes Claude Code treat each link like an external import. First, the linked rules don't load until she approves external imports for that project. Second, after approval only the rules without a `paths` field load, so any linked rule scoped to file patterns stays out. Rules kept in `~/.claude/rules/` avoid the approval, and they apply to every project on her machine.